**Getting wizard-generated Claude manifests to Microsoft 365 users**

Once the setup wizard has produced manifests for a third-party platform deployment of Claude for Microsoft 365, an admin uploads them, picks the recipients, and accepts permissions to finish. The file `manifest.xml` covers Excel, PowerPoint, and Word and goes in with the app type "Office Add-in". A deployment that includes Outlook needs the upload done again with `manifest-outlook.xml`, which becomes a second custom app. The uploads start in the Microsoft 365 Admin Center at Settings, then Integrated apps, then Upload custom apps.